**`multi_file_unavailable`**

`multi_file_unavailable` is a value of `error.details.error_code` on a `422` response from the Claude Compliance API's `GET /v1/compliance/apps/code/artifacts/{artifact_id}/versions/{version_id}`. It means the Artifact version cannot be returned as a single file, for example because it has more than one file. Add the query parameter `multi_file_format=zip`, which asks for a ZIP archive, when the error's message says to. A Claude Doc's or a Claude Sheet's multi-file version gets this error even with that parameter.